Rashid manages customer relationships for a subscription product. Today one client wants money back, another cannot sign in, and a third says updates have stopped flowing to an outside tool. He wants each message labelled properly before forwarding it.

Anthropic's customer-support plugin (repository anthropics/knowledge-work-plugins) includes the ticket-triage skill, whose taxonomy has a category for each case, with signal words that point to it:

- **Billing** covers payment, subscription, invoice or pricing issues. Its signal words include charge, refund, upgrade and downgrade.
- **Account** covers account access, permissions, settings or user management. Its signal words include login, password, SSO and locked out.
- **Integration** covers issues connecting to third-party tools or APIs. Its signal words include API, webhook, OAuth and sync.

The refund goes under Billing and the stalled sync under Integration. The sign-in problem points to Account, although the skill makes the category Bug when a bug is what prevents the login.